**Picking an interop technique by library type**

The kind of library being called decides how native and .NET code should be joined, according to the Zoom plugin's Video SDK Windows UI guide in Anthropic's knowledge-work-plugins repository. If a C# app calls a C library, the simpler route with no wrapper is P/Invoke. A COM library called from C# leads to COM Interop. When the direction is reversed and a C++ app consumes a .NET library, the answer is Reverse P/Invoke or COM. A native C++ library called from C#, which is the case of the Zoom Video SDK, calls for a C++/CLI wrapper.